# How small a first browser driver can be

A marina's developer wants Claude to check berth availability on a harbor authority website that offers no programmatic interface. She already has a thin wrapper around Playwright and expects weeks of glue code.

The browser toolset class, in beta in the Python and TypeScript SDKs, connects Claude's browser use tool to a driver, the code that operates the browser. A provider's driver is the place to start, and writing your own is an advanced case. A hand-written one extends `BetaAbstractBrowserToolset20260801` and holds on to `backend`, your wrapper around the automation library:

```python
from anthropic.tools.browser import BetaAbstractBrowserToolset20260801

class MyBrowser(BetaAbstractBrowserToolset20260801):
    def __init__(self, backend, **options):
        super().__init__(**options)
        self.backend = backend
```

Anthropic's advanced example fills that class with only five pieces: `navigate`, `screenshot`, `left_click`, `close`, and the state report that every driver needs (`_browser_state` in Python, `browserState` in TypeScript).